**Can I count on my system's `openssl.cnf` to mark my MCP tunnel CA properly, or should the command spell things out?**

Spell them out. When you generate the CA by hand for MCP tunnels on Claude Platform (research preview), passing three extensions on the command line makes it satisfy the tunnel's certificate requirements whatever defaults your distro ships in `openssl.cnf`:

```bash
openssl req -x509 -newkey rsa:2048 -nodes \
  -keyout data/ca.key -out data/ca.crt \
  -days 3650 -subj "/CN=mcp-tunnel-ca" \
  -addext "basicConstraints=critical,CA:TRUE" \
  -addext "keyUsage=critical,keyCertSign,cRLSign" \
  -addext "subjectKeyIdentifier=hash"
```

You only run this when installing the Anthropic Helm chart without programmatic access; in the other mode the setup component generates the CA. Use `openssl` 1.1.1 or later.